**Doesn't Claude do all its reasoning up front?**

*My mental model is that thinking happens once, at the start, and then the tool calls just play out. Is that how it works with adaptive thinking on `claude-opus-5-6`?*

No. With adaptive thinking and tools on the Claude API, `claude-opus-5-6` can reason again each time a tool result arrives, which is called interleaved thinking. Anthropic's inventory agent example, whose output text is illustrative, shows three rounds. Asked whether product MUG-7 will sell out before a reorder lands, Claude first thinks that it needs stock and sales, then looks up MUG-7. Seeing 140 units at 45 a week, it thinks again and looks up supplier SUP-2. After learning of the 4-week lead time, it thinks once more and answers.